**Q: We deploy one agent to both Google Cloud and Microsoft Foundry, and it relies on async compaction. Do I need a different Claude model allowlist for each?**

One list covers both, provided you mean Claude Models on Google Cloud (Google managed) and Microsoft Foundry (hosted on Anthropic). Background compaction, which summarizes history while turns continue, is in beta on the Messages API (`compact-2026-09-04`) and supports identical models on the two:

- Claude Fable 5.2, Fable 5.1, Fable 5
- Claude Mythos 5.2, Mythos 5.1, Mythos 5
- Claude Opus 5.6, Opus 5.5, Opus 5, Opus 4.8, Opus 4.7, Opus 4.6
- Claude Sonnet 5.6, Sonnet 5.5, Sonnet 5, Sonnet 4.6
- Claude Haiku 5.5

Microsoft Foundry (hosted on Azure) is different and has a shorter list.